Kofi raised `MAX_MCP_OUTPUT_TOKENS` well above its 25,000-token default, but Claude Code still swaps his wiki server's long pages for a file path. A second threshold, counted in characters, is responsible. For an MCP call that completes in the foreground, on a tool that doesn't declare `anthropic/maxResultSizeChars`, Claude Code saves a successful result with no image content to a file once it is longer than 50,000 characters, whatever its token count. The environment variable doesn't change this threshold.

Because Kofi maintains the server, he can set `_meta["anthropic/maxResultSizeChars"]` in the tool's `tools/list` entry to raise that tool's threshold, up to 500,000 characters. The 50,000-character rule concerns foreground calls; a call that Claude Code has moved to a background task reports its result through the task notification.